**When there is no file to point at**

Another team may own a skill that your agent needs, leaving your repository with no file whose path you could write. Put the resource's ID in that spot: `skill_...` for a skill, `agent_...` for an agent. An entry like `{type: anthropic, skill_id: xlsx}` is neither a path nor a bare ID, and it's passed through to the Claude API unchanged. Both forms work in files handled by `ant apply`, the command in `ant` CLI 1.30.0 and later that creates and updates Claude API resources from your repository.